`/apps/chat/projects`, an endpoint of Claude's organization analytics API, does not support the product dimension. A request to it that lists `product` in `group_by[]` (the parameter that breaks results out by a dimension) or in `filter[]` (the parameter that scopes results as `dimension:value`) is rejected. This differs from Get Connector Usage at `GET /v1/organizations/analytics/connectors`, where `product` works for both grouping and filtering.